**Decision Guide: Does the Datasite Plugin for Claude Fit a Deal Team?**

*Does the team use a Datasite virtual data room?* The Datasite plugin in the Claude marketplace connects Claude to the user's own Datasite virtual data room. According to the listing, that data room is the secure workspace where thousands of M&A (merger and acquisition) deals are facilitated annually.

*Is the team among the intended users?* The listing says the plugin is built for three groups: advisors, bankers and corporate development teams.

*What does the listing say about security and workflow?* It claims that the plugin involves no workflow interruptions and no security trade-offs. It also describes the plugin as "backed by the enterprise security and permissioning every transaction demands." Both points are the Datasite listing's claims.

*Do the tools match the work?* The plugin provides 19 of them, which a team can compare with its own tasks. Judged by name, they fall into these areas:

- Projects and subscriptions: `setupProject`, `listProjects`, `getProjectOverview`, `listSubscriptions`
- Content and documents: `createContent`, `uploadContent`, `updateContent`, `listFolderContents`, `searchDocuments`
- Users and members: `inviteUser`, `getMembers`, `updateMembership`
- Roles, access and permissions: `manageRole`, `getAccessControl`, `grantFeatureAccess`, `updatePermissions`
- Questions and Q&A: `manageQuestion`, `getQAStatus`
- Disclaimers: `acceptDisclaimer`

This sorting rests on the tool names alone, as the marketplace listing presents the 19 tools in a single list without categories.